Publishing to the App Store in three clicks, after describing a real mobile app in plain English, is the claim made in Rork's listing in Anthropic's "Powered by Claude" directory of businesses that use Claude. Building and deploying full-stack apps directly in a browser, with no installation, setup or configuration and whether or not the user is technical, is what Replit offers. Code generation and automated workflows for teams building and deploying applications describe Lovable. The directory places all three in its Coding tools category.